**What kinds of jobs are dynamic workflows actually good for, and what's the catch?**

In Claude Managed Agents (beta), turn them on for every agent that uses other agents and for any job with many pieces: reviewing hundreds of documents, cross-checking many sources, or repeating one step across many items. The agent writes a program that runs many agents in phases, and the server executes it in the background. The catch is cost. Every agent in a run uses tokens, so the session needs a budget. In Python:

```python
session = client.beta.sessions.create(
    agent=orchestrator.id, environment_id=env.id, async_tools={"type": "enabled"},
    budget={"type": "limit", "max_list_cost": {"amount": "2500", "currency": "USD"}},
)
```

The amount is in cents, so `"2500"` is $25. If keeping cost down is the priority, set `workflows: {"type": "disabled"}` instead.